**Matching a development problem to what Qodo offers**

Qodo builds code-quality products on Claude. This guide starts from a team's problem and names the Qodo capability that addresses it. The capabilities and results are those reported in Anthropic's customer story on Qodo.

**If developers are held up by code they do not know,** the fit is Qodo Aware. It explains complex dependencies so that a team can navigate an unfamiliar codebase and make contributions immediately.

**If bugs and edge cases surface only in code review,** the fit is Qodo Gen. This extension for the IDE (integrated development environment) automatically generates tests and identifies bugs before review starts. It had 40,000 monthly active users, according to the customer story.

**If pull requests go stale or are abandoned,** look at Qodo's review recommendations. A pull request (PR) is a proposed code change awaiting review. Teams using Qodo are reported to have shorter review cycles because the recommendations are actionable and can be applied directly.

**If reviewers struggle to understand AI-generated code,** Qodo generates clear PR descriptions that help developers follow it.

**If delivered code drifts from what was requested,** Qodo checks that code complies with ticket requirements.

**If existing scanners let problems through,** the customer story says that Qodo with Claude detects complex security vulnerabilities that syntax analysis tools miss, along with subtle behavioral issues that traditional static analysis tools miss. After Qodo identified one critical security vulnerability, a customer noted: "This issue was very hard to catch for engineers after hours of investigating."